In-app sign-in is the setup in which Claude Code signs developers in to their organization's cloud provider through Google, Workforce Identity or Entra ID, as configured in the Enterprise Admin Console. A developer who is signed in to the organization gets its changes with the first Claude Code version that has that in-app sign-in. The `broker` sign-in flow follows different timing: the changes arrive once the admin allows browser sign-in in place of the broker and the developer has Claude Code 2.1.345 or later. Admins should tell developers before either change takes effect.